**As a consultant I set up Claude spend reporting for different clients. Some build on the API, some have Claude Enterprise. Is any one reporting API common to both?**

The Usage and Cost Analytics API, which is in beta, is the common one. Anthropic has three APIs for usage and cost data, and the client's Claude product decides which ones they can call and with which key. The other two are legacy, and each serves only one product.

The credential still differs by client. A Claude Console (Claude Platform) organization calls the Usage and Cost Analytics API with an Admin API key (`sk-ant-admin01-...`) or another Admin API credential. A Claude Enterprise (claude.ai) organization calls it with an Analytics API key. Find out which product the client uses before asking for a key.